One environment variable can displace Workload Identity Federation for the Anthropic SDK and CLI, which would authenticate with its value if they found it set. The same variable is handy for a cURL status check in the Claude Platform OAuth linked billing beta, where it carries the operator service account's access token. Set it only where cURL runs. Its name is `ANTHROPIC_AUTH_TOKEN`, and the check uses it as follows:

```bash
curl "https://api.anthropic.com/v1/user_profiles/uprof_01HV9Z?oauth_app_id=clid_01ABcDeFgHiJkLmNoPqRsTuV" \
  -H "authorization: Bearer $ANTHROPIC_AUTH_TOKEN" \
  -H "anthropic-version: 2026-10-21" \
  -H "anthropic-beta: user-profiles-search-2026-08-30"
```